A QA tester is writing test cases for a Model Context Protocol (MCP) client that signs in to servers over HTTP. She needs a list of server addresses that should pass and fail when the client names a token's target.

That target is the canonical URI, which the client sends in the `resource` parameter of authorization and token requests. The MCP authorization specification (version 2026-07-28) gives these valid examples:

- `https://mcp.example.com/mcp`
- `https://mcp.example.com`
- `https://mcp.example.com:8443`
- `https://mcp.example.com/server/mcp`, when the path is necessary to identify an individual MCP server

Two examples are invalid. `mcp.example.com` fails because the scheme is missing, and `https://mcp.example.com#fragment` fails because it contains a fragment. Her passing cases therefore cover a bare host, an explicit port and paths, while her failing cases cover a missing scheme and a fragment.